Support tickets at a camera-rental marketplace pass through two steps: a Claude Haiku model labels each ticket, and a Claude Sonnet model drafts the reply. Both steps return text that a hand-written parser picks apart, and the developer wants fixed-shape JSON from each without leaving those model families.

Structured outputs, a stable Claude Platform feature, make Claude's response follow a JSON schema included in the request. Two Haiku models support them: `claude-haiku-5-5` and `claude-haiku-4-5-20251001`. Four Sonnet models do: `claude-sonnet-4-6`, `claude-sonnet-5`, `claude-sonnet-5-5` and `claude-sonnet-5-6`. The developer checks both configured IDs against these six. In the Python SDK, each step then calls `client.messages.parse` with its model ID as `model` and a Pydantic class as `output_format`, and reads the result from `parsed_output`.